**Q: `fallbacks: "default"` is set, yet I still got a refusal. Why?**

Default routing in the Claude API's server-side fallback beta (`server-side-fallback-2026-07-01`) picks a model from the refusal's category, and several situations end in a refusal anyway:

- The selected model declined too. Routing goes only one level deep, so that second refusal becomes the response.
- The category has no recommended model, or it's excluded from server-side fallback. The original refusal stands.
- You lack access to the routed model. The API drops such models without an error, and if none remains for that category, the original refusal stands.
- The requested model has no fallback models at all. The request then runs on that model alone.